`onFailure: "block"` is a hook option that Claude Code, Anthropic's agentic coding tool, added in version 2.1.295. It applies to command hooks and HTTP hooks. With it set, three kinds of failure block the action instead of letting it through: the hook can't start, the hook times out, or the hook exits with an unexpected code.

```
onFailure: "block"
```